**Q: I've written agent loops before and would rather not operate another one. Can Anthropic run it, and how would I find out what the agent is doing?**

Anthropic can run it. Instead of operating your own agent loop, the cycle in which Claude acts, observes and decides, you can use a sandboxed, managed agent on the Claude Platform. Anthropic runs the loop and reports back through an event stream, which your code consumes. The final section of the Claude Academy course Claude Platform 101 covers when to run your own loop and when to hand it to Anthropic, then has you build a managed agent end to end.